Dynamic filtering in the web fetch tool (`web_fetch_20260209` or later, on Claude 4.6 and later models and Claude Mythos Preview) runs on the code execution tool. The Claude API enables code execution automatically for such a request, so it needs no entry in the `tools` array. Claude uses it to filter fetched content before loading that content into context. In the Python SDK, this argument to `client.messages.create` is enough:

```python
tools=[{"type": "web_fetch_20260318", "name": "web_fetch"}]
```